A CI job that calls the Claude Messages API may start failing after it moves to a different network. If the response has status 403, the error type `permission_error`, and the text `Your IP address isn't in this organization's allowed range.`, the job's public address is missing from the IP ranges that the organization allows. A Claude Code user in a Claude Enterprise organization gets that same sentence in a 403 API error when blocked. In both cases the rejection comes from the organization's IP allowlist, a beta feature.